**Checklist, please: which values must I provide once `store.backend` is `postgres` on self-hosted Claude Managed Agents?**

Three settings have no default and become required:

1. `store.database_url` (`CMA_STORE__DATABASE_URL`), the PostgreSQL connection string.
2. `server.api_key` (`CMA_SERVER__API_KEY`), the server API key. You can omit it only when `auth.refuse_server_api_key` is `true`.
3. `store.credentials_encryption_key`, which encrypts stored credentials and can be set only through `CMA_STORE__CREDENTIALS_ENCRYPTION_KEY`. The Docker Compose and Kubernetes installs set it.

The third can be skipped when `store.allow_unencrypted_credentials` is `true`, at the cost of plain-text credentials in the database. Even that exception fails if the database has ever had a key, if you run Docker Compose, if `git.allowed_hostnames` is set, or if you store OAuth credentials without a secret manager.